**Q: I sprinkled `print()` calls through my local MCP server to debug a tool, and nothing shows up in my terminal. Is my tool even running?**

It may well be running, because text printed on a local MCP server usually isn't seen. With the MCP Python SDK, `mcp.run()` starts the server over stdio (standard input and output). The app that launched the server, such as Claude Code, reads the server's answers from standard output, and that is exactly where Python's `print()` writes. The output goes to Claude Code instead of your terminal.

On a stdio server, only MCP messages can go to standard output, so remove the `print()` calls. Python's `logging` module writes to standard error, which apps can show as the server's log.